The `references/` directory of the clinical-trial-protocol-skill, in Anthropic's anthropics/healthcare repository, contains one independent subskill for each step of the workflow. There are six files, numbered to match Steps 0 through 5, and the last of them handles NIH protocol generation:

```
references/
├── 00-initialize-intervention.md
├── 01-research-protocols.md
├── 02-protocol-foundation.md
├── 03-protocol-intervention.md
├── 04-protocol-operations.md
└── 05-generate-document.md
```